One of a reseller's client companies has rebranded, and the account manager, Leila, notices that the old company name still appears on its record in the Claude API. She asks a developer whether the record has to be recreated.

It doesn't. The record is a user profile, which represents an entity that the platform serves, such as a company it resells Claude access to. The beta Update User Profile endpoint, `POST /v1/user_profiles/{user_profile_id}`, takes an optional `name` body parameter whose type is a string or null. A string must be 1 to 255 characters long. If `name` is present, it replaces the stored name:

```bash
curl https://api.anthropic.com/v1/user_profiles/$USER_PROFILE_ID \
    -H 'Content-Type: application/json' \
    -H 'anthropic-version: 2026-10-21' \
    -H "Authorization: Bearer $ANTHROPIC_API_KEY" \
    -d '{"name": "Harbor Lane Studios"}'
```

Updates that omit `name` keep the stored name as it is.